**One part stands still, the other keeps growing**

Each request from a research agent repeats the same long instructions and then adds more history than the request before it. On the Claude API these halves call for different caching tools. The unchanging instructions get a hand-placed breakpoint, a `cache_control` marker on their last block. The expanding history is left to automatic caching, requested with `cache_control` at the request's top level, provided the model and platform support it.

```json
{
  "system": [
    {"type": "text", "text": "<research guidelines>", "cache_control": {"type": "ephemeral"}}
  ],
  "cache_control": {"type": "ephemeral"}
}
```